**Claude asked to read a file just as the background job ended**

While a slow job ran, Claude called your `read_file` tool through the Messages API, and the job finished before you replied. Build one `user` message that holds both the file's result and the job's outcome. Either block may come first. If the message also has text, that text follows both blocks, since results lead in any `user` message. This is where async tools place a late result whenever the previous response from Claude included tool calls.